An evaluation harness that scores answers by token probability loses its input once its OpenAI SDK client targets the Claude API. The same is true for a report that groups runs by tier or by fingerprint. Anthropic's OpenAI SDK compatibility layer, which exists mainly to test and compare model capabilities, returns nothing in the three fields involved. Those fields are `logprobs`, `service_tier` and `system_fingerprint`, and each is empty in every response.